**Capping a Claude interview at ten questions**

To have Claude populate context files from your answers, limit the interview to ten questions at most, asked singly, and request progress updates. First tell Claude to add your attached "sharing rules" file (your data-sharing rules) to your folder, then continue:

```
interview me so you can fill in the files you set up for me. Ask one question at a time, ten at most. Then fill in the files and keep me updated on what you are doing.
```

This wording is used in "Let Claude interview you," part of the beta Claude Academy course AI Fluency for Scientists.